**Q: Dagster+ MCP run tools: exact names?**

Dagster+ MCP, the Claude marketplace plugin for working with a Dagster+ deployment, has five tools for runs and for launching work:

```
get_run
get_run_logs
get_run_alert_notifications
launch_asset_run
launch_job_run
```

Three of the names begin with `get_run`, and two begin with `launch_`. There is one launch tool named for assets, `launch_asset_run`, and another named for jobs, `launch_job_run`. These five fit the plugin's stated abilities, which include giving Claude access to run logs to help trace failures and letting you launch or rerun work directly from the conversation.